To support customers well, an app developer needs to know what appears in front of them. When a customer asks about an approval page, a spend cap, or an email tied to the app's Claude billing connection, the feature involved is Linked billing in Claude Platform OAuth. Anthropic describes these three customer-facing parts for developers, with customer support as the stated purpose. Because Claude Platform OAuth is still in beta as prerelease software, it might not suit production use, and how it behaves may change.